VPC Service Controls blocks data sharing by default on Claude Models on Google Cloud (Google managed). Data sharing is the setting that gives Anthropic access to prompts and responses for Claude Opus 5.6, and that model needs it unless the project is approved for zero data retention. When VPC Service Controls protects your project, file a support case with Google Cloud to have data sharing allowed.